The search tool in a Claude API tool search request should be declared with no `defer_loading` field, so that it loads into context immediately:

```json
{
  "type": "tool_search_tool_regex_20251119",
  "name": "tool_search_tool_regex"
}
```

Declared this way, it satisfies the rule that at least one tool stays non-deferred. When `defer_loading: true` is put on the search tool as well as on all the others, the API doesn't process the request. It answers with status 400 and the text "At least one tool must have defer_loading=false. All tools cannot be deferred."